**Agents That Remember**

"Agents That Remember" is an Anthropic Code with Claude workshop in `agents-that-remember/` of the GitHub repository `anthropics/cwc-workshops`. It opens with a Managed Agent that is visibly amnesiac across sessions, then layers in memory primitives one at a time. First comes a memory store for cross-session persistence. After that, the Dreaming Service consolidates past transcripts. The workshop describes the change as going "goldfish to colleague" in 45 minutes.